How does a Claude Managed Agents agent begin work at regular times with nobody creating each session? It runs on a cron schedule, and the agent starts the sessions on its own. A nightly job is a typical fit for this pattern. The feature that provides cron-based runs of an agent is the scheduled deployment.